A tool's scope in the Managed Agents MCP server (TypeScript) quickstart is one of `"agent"`, `"session"` or `"listing"`, given when the tool is registered in `src/tools.ts`. The scope is what runs the `ALLOWED_AGENT_IDS` check. It must also agree with the tool's zod schema: if the scope doesn't match the schema, registration throws an error.